`eager_input_streaming: true` changes both the timing and the shape of tool input fragments in a streamed Claude API response. Delivery begins when Claude starts the parameter, and every fragment goes out the moment it is written. Relative to buffered streaming, where the API buffers and validates each value first, these fragments are typically longer and break in the middle of a word less often. One exception is a strict tool, whose input can still arrive in larger parts or all at once.